Fresh out of a security course, junior engineer Leila spots a timing side-channel in her team's vulnerability list and is surprised to find it at the bottom. She asks whether the rating is a mistake.

The rating came from Claude Security, in beta for users on Claude Enterprise plans, and it follows the criteria for Low, the lowest of the four severities (Critical, High, Medium, Low). A Low finding has limited impact. It also needs a login or network proximity, plus special conditions that are outside the attacker's control. The typical example is close to what Leila found: a timing side-channel requiring network proximity and thousands of requests. Claude Security sets severity for each finding according to how exploitable it is in the codebase, using the project's threat model, so the category alone does not determine the rating.